Seeing null for a Claude Tag setting, when `include_inherited` was not used, indicates that this particular settings level does not set it and that the setting is inherited. A Slack channel whose `guest_policy` is null under these conditions therefore has no guest policy of its own. In the beta Claude Tag API this rule belongs to the `BetaClaudeTagSettings` object.